Some contract language leaves it open which party ends up with the intellectual property. In anthropics/claude-for-legal, a subjective allocation question of that kind is not one for Claude to settle quietly. The expected handling is to lay out the considerations on each side and mark the clause for an attorney to review. This rule is labeled the decision posture, and it appears as the fifth instruction of the ip-legal plugin's ip-clause-review skill.